`TitledMultiSelectEnumSchema` describes a pick-several field with labeled options in a Model Context Protocol (MCP) `elicitation/create` form, version 2026-07-28. In this full example, `items.anyOf` pairs each hex `const` value with a `title` label, `minItems` and `maxItems` allow one or two selections, and `default` lists the values for red and green.

```json
{
  "type": "array",
  "title": "Color Selection",
  "description": "Choose your favorite colors",
  "minItems": 1,
  "maxItems": 2,
  "items": {
    "anyOf": [
      { "const": "#FF0000", "title": "Red" },
      { "const": "#00FF00", "title": "Green" },
      { "const": "#0000FF", "title": "Blue" }
    ]
  },
  "default": ["#FF0000", "#00FF00"]
}
```